**Running Claude Code plugin evals on an untrusted directory without a terminal**

Claude Code asks for confirmation the first time `claude plugin eval` targets a plugin directory it hasn't trusted. That question can't be shown when input or output isn't a terminal, or when `--json` is used. Answering it once in an interactive terminal with `claude plugin eval <dir>` clears the problem, and `--trust-plugin` avoids it for plugins whose code and suite you already trust. Otherwise the command fails with "is not a trusted plugin directory, and this run cannot stop to ask you about it".

```bash
claude plugin eval ./plugins/formatter --json --trust-plugin
```